Consider an assistant turn from the Claude API with a thinking block first and a `text` block second. To cache the thinking with prompt caching, mark a block after it, since the thinking that precedes the marked block is cached too. Code that marks the thinking block directly fails with the 400 error `messages.{i}.content.{j}.thinking.cache_control: Extra inputs are not permitted`. The marker in question, which must move to the later block, is `cache_control`.